A developer runs a short nightly job that makes one tool call to a Model Context Protocol (MCP) analytics server. Fetching the whole tool list on every run, just to learn which arguments are copied into headers, feels wasteful to him.

SEP-2243 (created 2026-02-04, Final) allows a shortcut on the Streamable HTTP transport. Clients MAY pre-load tool definitions by other means, such as a previous session or configuration, and so emit `Mcp-Param-*` headers without a prior `tools/list` call. These headers mirror the parameters that the tool's `inputSchema` marks with `x-mcp-header`.

He can store the `query_analytics` definition, where `tenant_id` has `"x-mcp-header": "TenantId"`, and send `Mcp-Param-TenantId: acme-corp` on the first request. The most recently obtained schema MUST be used. If the server rejects the headers as missing or mismatched, the job SHOULD call `tools/list` and retry. Authoritative requirements remain in the current MCP specification.